Amara can't pair her live Claude Code session with her claude.ai account, and she has been removing settings one at a time to guess which one is responsible. Her shell profile and settings files still hold leftovers from her team's LLM gateway, a proxy in front of the model provider.

The pairing feature is Remote Control, and Claude Code can name the obstacle for her:

```bash
claude doctor
```

The Remote Control section of the output names what is currently blocking Remote Control. In a gateway setup, the feature is unavailable while `ANTHROPIC_API_KEY`, `ANTHROPIC_AUTH_TOKEN`, or an `apiKeyHelper` is active, and while `ANTHROPIC_BASE_URL` points at a non-Anthropic host. To restore it, Amara logs in with claude.ai and unsets both the gateway credential and `ANTHROPIC_BASE_URL`. It stays unavailable if her organization uses company sign-in.